**`AnthropicSelfHostedEnvironmentAccess` and `roles/claude.user` side by side**

`AnthropicSelfHostedEnvironmentAccess` and `roles/claude.user` fill the same slot on different platforms: each authorizes the worker of a self-hosted Claude Managed Agents (beta) environment, meaning the process that claims work and executes tools on your infrastructure.

| Platform | Permission | Applied to |
|---|---|---|
| Claude Platform on AWS | managed policy `AnthropicSelfHostedEnvironmentAccess` | the worker's principal |
| Claude Models on Google Cloud (Anthropic managed) | role `roles/claude.user` | the project |

Note the reach of the Google Cloud role. It extends to all of the project's workspaces, not only the one that holds the environment.